Ninety minutes is the time a supervisor gets back even without scheduling anything, according to the README of Anthropic's Claude for Manufacturing plugin. The page that results from a manual request is identical to the one from the scheduled morning plant pulse, and the README describes beginning this way as legitimate. The manual trigger is the phrase "morning report".